**Questions and answers on `/build-zoom-virtual-agent`**

*What is it, and where does it live?*
It is a skill in the partner-built Zoom plugin for Claude, found in Anthropic's GitHub repository anthropics/knowledge-work-plugins at `partner-built/zoom-plugin/skills/virtual-agent/SKILL.md`. Its name is `build-zoom-virtual-agent`, and it serves as reference for Zoom Virtual Agent.

*At what point is it meant to be used?*
It is meant for use after routing to a virtual-agent workflow. The tasks that it supports are web embeds, Android or iOS wrapper integrations, knowledge-base sync, lifecycle handling and troubleshooting.

*What lifecycle does it describe?*
The pattern has six steps. An integration begins with a campaign or entry ID configured in Virtual Agent admin, then initializes the SDK in a web or WebView container and waits for readiness before calling APIs. Bridge handlers are registered when native orchestration is needed. After that, the integration handles the conversation lifecycle and UI state, and it finishes by ending the chat and cleaning up listeners.

*Which names matter in the last two steps?*
The conversation lifecycle is handled through `engagement_started` and `engagement_ended`, together with UI state. The chat is ended with `endChat`, and listener cleanup follows.

*Where does a developer look when something breaks?*
`RUNBOOK.md` is the skill's 5-minute checklist for preflight and debugging, and `troubleshooting/common-drift-and-breaks.md` is its troubleshooting file. Other linked files cover versioning and drift, samples validation, environment variables, high-level scenarios, and architecture and lifecycle.